**Decision guide: does Langfuse Observability answer your question about a Claude Code session?**

A developer considering the Langfuse Observability plugin can compare the question at hand with what the plugin's Claude marketplace listing says it makes visible.

- *Which calls to a model took place?* Model calls are the first item that the listing names.
- *How many tokens were used?* Token usage is covered.
- *How long did responses take?* This is latency, which also appears in the description.
- *What path did the agent follow through its work?* The listing calls this agent execution flow.

These four areas are the ones the listing claims, so a question that matches one of them falls within the plugin's stated purpose.

Two further checks concern fit with existing tools. The first is the destination: trace data, the recorded account of a session's activity, goes to Langfuse. The second is the kind of tracing: the plugin instruments Claude Code sessions with tracing that is compatible with OpenTelemetry.

Someone who wants to read the code before installing can follow the "View source" link beside the "Plugin source" label. That link is on the listing at claude.com/marketplace/plugins/langfuse-observability, where the plugin is presented as "The Langfuse x Claude Code Observability Plugin".